How can you tell that an upload for an MCP tunnel succeeded? A fingerprint and an expiry date show up in the certificate list, and the slot count on the header increments. Those signs appear in the **Certificates** area of the tunnel's detail page in the Claude Console. The item you added is a CA certificate, which Anthropic relies on to verify inner TLS, the TLS to your proxy. This applies to MCP tunnels on Claude Platform, a research preview feature.